Orders for Wei's camping cookware on Amazon fell sharply this week, and he can't tell why. He is tempted to start changing things at once, but he would prefer to understand the cause before he touches anything.

With the Amazon Selling Partner plugin connected, he can run this slash command in Claude:

```
/sp-sales-drop
```

The plugin, currently in beta on the Claude marketplace, links a seller's Amazon Seller Central account to Claude. Its listing says that `/sp-sales-drop` diagnoses why the seller's Amazon sales dropped and gives safe next steps.

Those two parts match what Wei is after: an explanation for the decline and safe steps to take in response. The listing also says that the plugin's recommendations are grounded in the seller's own data, so the advice is meant to reflect Wei's account and not sellers in general.